The Claude in Chrome research preview, announced by Anthropic on August 25, 2025, was a controlled test of a Chrome extension through which trusted users could instruct Claude to take actions in the browser on their behalf. Anthropic said the preview allowed it to partner with those users in authentic conditions. The stated result would be to reveal which of the protections Anthropic had in place at the time were working and which needed work.